**What comes back after updating a Claude Tag Slack channel**

A successful change to a Slack channel's Claude Tag settings is answered with a description of that channel. Such a description can hold either of two views: the settings stored by the channel itself, or the settings that apply in it, which is the view tied to `include_inherited`. The Claude API's beta Update Slack Channel endpoint names this return type `BetaClaudeTagSlackChannel`.